Recurring work inside a Claude Code session arrived in version 2.1.71 in two forms. One was a set of cron scheduling tools for repeating prompts within a session. The other was a command for running a prompt or slash command on an interval, as in `/loop 5m check the deploy`. To halt scheduled cron jobs at once in the middle of a session, version 2.1.72 introduced an environment variable named `CLAUDE_CODE_DISABLE_CRON`.